Invoices, contracts and proposals can be produced as new PDF files from a written prompt in Claude. These three document types are the examples of PDF generation given in the Claude marketplace listing of a plugin that links Claude to the pdf.net service. That plugin is PDF.net, whose short description reads "Generate and edit pdfs."